**Multi-stage validation**

Multi-stage validation is a Claude Code hook pattern from the advanced reference of plugin-dev's hook-development skill. It places two hooks under a single `PreToolUse` entry whose matcher is `"Bash"`. The command hook runs a script for a fast deterministic check, and the prompt hook supplies a prompt for intelligent analysis. In the example, the timeouts are 5 for the script and 15 for the prompt.

```json
{
  "PreToolUse": [
    {
      "matcher": "Bash",
      "hooks": [
        {
          "type": "command",
          "command": "bash ${CLAUDE_PLUGIN_ROOT}/scripts/quick-check.sh",
          "timeout": 5
        },
        {
          "type": "prompt",
          "prompt": "Deep analysis of bash command: $TOOL_INPUT",
          "timeout": 15
        }
      ]
    }
  ]
}
```